**Linked** is the state Anthropic's Verification Portal shows when an AWS account or Google Cloud project has finished linking to the organization that creates a platform's user profiles, the Claude Platform records for end customers. Two steps come between starting the link and that state. Someone who can manage IAM in the account or project follows the portal's instructions, and then the person who started the link returns to the portal and completes the verification.